**Controller role in Claude for Work**

"Controller" is the role that a commercial customer holds when it creates a Claude for Work account, meaning a Team or Enterprise plan. Under Anthropic's Commercial Terms of Service, that customer is the Controller of the data that its Users submit. Holding the role means that the customer decides who can be a member of its team, instructs Anthropic on how submitted data can be used, and may access and export that data.